# Where `cache_control` goes in a message thread

Prompt caching stays your decision when you use message threads, the beta feature of the Claude Messages API that holds a conversation server-side so later requests send only new messages. A thread caches nothing for you. Two placements of `cache_control` follow different rules in a thread.

**Attached to `system` or `tools`.** A thread reads its system prompt and tool definitions from the create request, the first one, and nowhere else. Any `cache_control` on them goes along on that request only. Wanting a different prompt or tool set later means opening a new thread: another create request with the whole conversation and the new values.

**At the top level of the request.** This placement is a fixed field. Its value must match on every request in the thread, and altering it returns a 400 `thread_fingerprint_mismatch`.

The SDK thread helper, which is preferred over writing the `thread` field by hand, takes the top-level form as an optional argument that caches each turn. In Python:

```python
import anthropic

client = anthropic.Anthropic()

thread = client.beta.messages.thread(
    model="claude-opus-5-6",
    max_tokens=16000,
    cache_control={"type": "ephemeral"},
    system="You are a librarian. Recommend one book at a time.",
    unsupported_request_behavior="continue_unthreaded",
)

thread.send({"role": "user", "content": "I like sea stories."})
reply = thread.send({"role": "user", "content": "Something shorter?"})

for block in reply.content:
    if block.type == "text":
        print(block.text)
```

Building `thread` makes no API call. The first `send` creates the thread and the second continues it. Behind those calls the helper adds the beta header, strips `system` and `tools` from continue requests, and replays the conversation when the thread cannot be continued. Its record of the conversation lives in memory only, so an application whose conversations must survive a process restart saves its own copy.